**Follow-up model calls from a Claude Code mod**

Rafael is building a mod for Claude Code that asks the model a follow-up question about an ongoing conversation. His workaround has been to glue the earlier exchange into one long piece of text and send it from scratch on every call.

Mods call the model through `$.model.complete` and `$.model.stream`. Claude Code 2.1.339 (December 7, 2026) added three things to both: messages, tools and a `from` option. The `from` option continues a conversation from its cached prefix, meaning the earlier part of the conversation that is already cached.

Rafael can replace his glued text with messages, give the call tools, and use `from` for the follow-up question. Since both functions received the additions, this works whether his mod uses `$.model.complete` or `$.model.stream`, on version 2.1.339 or later.